One long checklist is what a volunteer engineer at an animal-shelter network drafted for the certificates behind Claude's adoption-listing tools. Some lines contradict each other, such as RSA being both allowed and forbidden for the signing root.

The list mixes rules with different scopes. The certificate requirements for MCP tunnels in Claude Enterprise apply to your own certificates and form two sets. The first covers the certificate authority (CA). Most of its items are general, but a few belong to one certificate option: **Your own CA** demands an ECDSA key without a passphrase and more than 90 days of remaining validity, while **Your own server certificate** accepts ECDSA or RSA of 2,048 bits or larger. The second set covers the server certificate and applies only when you issue it.

The engineer keeps the general CA items, adds the chosen option's items, and includes the server set when issuing that certificate.